**I assumed `invalid_request_error` from the Claude API always meant HTTP 400. Is that safe to hard-code?**

No. A 400 with `invalid_request_error` is the standard pairing, and it tells you that something is wrong with the format or content of the request you sent. However, the Claude API might also attach that same type to other 4XX status codes that don't have a listed error type of their own. The 4XX codes with dedicated types are 401, 402, 403, 404, 409, 413 and 429.

Log the HTTP status and the error type as separate values instead of deriving one from the other. Then read the `message` field inside the response's `error` object, which may name the problem with your request.